**Getting readable, signed reasoning from Claude Sonnet 5.5**

To print why Claude Sonnet 5.5 chose a tool or how it read a result, a Python program needs thinking blocks that contain text, which the model's default display setting leaves empty. A summary of the reasoning can be requested instead. It arrives in `block.thinking`, and the block also has a `signature`, as a Claude Cookbook run showed both ahead of the tool calls and following the tool results. The request option for this is `thinking={"type": "adaptive", "display": "summarized"}`.

```python
for block in response.content:
    if block.type == "thinking":
        print(block.thinking)
        print(bool(getattr(block, "signature", None)))
```